**Q: I'm getting `SDKERR_WRONG_USAGE` from a Zoom Windows Meeting SDK method. I take that to mean I passed a bad argument. Is that the explanation?**

That is not the cause given by the partner-built Zoom plugin's Windows Meeting SDK guide, which is in Anthropic's knowledge-work-plugins repository. According to the guide, methods return `SDKERR_WRONG_USAGE` when they are called at the wrong time or with insufficient permissions. It recommends three checks: read the method's documentation for prerequisites, verify that the app is in the correct meeting state, and, if the method requires it, check whether you are the host or a co-host. Timing and permissions are therefore the places to start.